**Questions and answers: Evan Magnussen on auto mode at Garner Health**

Evan Magnussen is the platform engineering manager at Garner Health, a healthcare technology company. His views below come from "Running auto mode in production," which Anthropic published on August 7, 2026.

**What is auto mode?**
It is the default setting in Claude Code as of that date. A classifier evaluates each action an agent wants to run and blocks those that look potentially harmful, so the user is not asked to approve every command.

**What did auto mode make possible at Garner?**
Garner has a standardized software development lifecycle for its entire engineering organization. Magnussen notes that its research-heavy stages could not be done before auto mode. One such stage is what he calls "antagonistic research," in which the agent pressure-tests its own assumptions ahead of implementation.

**What does he advise other enterprises to do?**
His advice is to lean in while building the right controls. The aim he gives is to empower engineers and ensure safe deployment at the same time.

**What would he avoid?**
He would not tell everyone to go build their own workflows while the company has no telemetry. That combination, he said, "would be very dangerous."

**Why is Garner confident in its own rollout?**
Magnussen credits two conditions that Garner has put in place: it has the telemetry, and the workflows it has built out are relatively standard. Because of these, he said, "we have much more confidence."